**How to set up typing, dictation and rendering preferences in Claude Code**

This procedure uses the user settings file, `~/.claude/settings.json`, which is in scope for every key mentioned.

**Step 1: leave INSERT mode from the home row.** Vim users who habitually type `jj` can add `vimInsertModeRemaps`, which maps a two-key INSERT-mode sequence to Escape. Placement matters for this key: it goes in user or managed settings only, so neither `.claude/settings.json` nor `.claude/settings.local.json` will do.

**Step 2: turn on voice dictation.** Use `voice`, which enables dictation and lets you pick hold or tap mode. Existing configurations may contain `voiceEnabled` instead, the older single-key form for turning dictation on. Both keys are accepted in any settings file.

**Step 3: pick a renderer.** Claude Code offers a fullscreen terminal renderer and a classic one, and `tui` chooses between them. If you go fullscreen and don't want mouse-wheel acceleration, `wheelScrollAccelerationEnabled` is the key that turns it off there.

**Step 4: settle the colors.** Set `theme` to choose the interface color theme, either a built-in one or a custom one. To read diffs and code blocks without syntax highlighting, use `syntaxHighlightingDisabled`.

The keys in steps 2 to 4 can also appear in project, local or managed settings, where managed means settings deployed by your organization. Of everything above, only the vim remap has a narrower scope.